**The `anthropic-user-profile-id` header**

`anthropic-user-profile-id` is a Claude API request header that attributes a request to the entity behind a user profile. Its value is the profile's `id`, which starts with `uprof_`. Messages, Message Batches and token counting requests can send it. A user profile, returned by the beta API as a `BetaUserProfile` object, records an entity that a platform serves, such as an end-user of its product or a company that it resells Claude access to.

```
anthropic-user-profile-id: uprof_011CZkZCu8hGbp5mYRQgUmz9
```